**I've been reading through the equity-research plugin in anthropics/financial-services. My understanding is that the sector command only sizes the market and leaves out competition. Have I got that right?**

No, its scope is wider than that. The sector command in the equity-research plugin of Anthropic's anthropics/financial-services repository asks Claude for an industry landscape report with three subjects: market sizing, competitive dynamics, and investment implications. It also directs Claude to load the `sector-overview` skill for the job. The instruction in `commands/sector.md` reads:

```
Load the `sector-overview` skill and create an industry landscape report covering market sizing, competitive dynamics, and investment implications.
```

Bear in mind the repository's own warning: its README says that nothing in it constitutes investment, legal, tax, or accounting advice, and that its agents draft analyst work product for review by a qualified professional, with users responsible for verifying outputs.